The Claude for Word custom manifest is an XML file published at https://pivot.claude.ai/manifest-word.xml. IT administrators use it to deploy the add-in when their organization has disabled the Microsoft 365 setting "Let users access the Office Store". With that setting off, admin-deployed add-ins may not appear for users, and deploying with the manifest works around the problem. The downloaded file should be saved to a secure location.